**`budget.limit.max_list_cost.amount` in `anthropic_beta_deployments`**

`budget.limit.max_list_cost.amount` gives the size of a Claude Managed Agents deployment's per-session spend ceiling in the Anthropic Terraform provider's `anthropic_beta_deployments` data source. The value is in minor units of the currency, meaning cents for USD, and is written as an integer decimal string with no leading zeros. "2500" is $25.00 and "50" is fifty cents. It is a string rather than a number so that no float rounding is ever applied.

```hcl
data "anthropic_beta_deployments" "all" {}

output "amount_in_cents" {
  value = {
    for d in data.anthropic_beta_deployments.all.items :
    d.id => d.budget.limit.max_list_cost.amount if d.budget != null
  }
}
```